**Getting a current ID token after a Claude sign-in**

Some time after a person signs in with Claude (beta), an app may want to check that their access hasn't ended, or may need a current ID token for another reason. The way to get one is a refresh: send a token request carrying the app's `refresh_token`, with `grant_type` set to `refresh_token`. A developer familiar with refreshing billing connections shouldn't carry those rules over, since the sign-in refresh rules take their place for sign-ins.